Dmitri prepares laptops for new hires. His checklist says to open Claude Code, install the team's add-on, and close it again, and he would prefer a single line that he can run along with his other terminal commands.

Claude Code can install a plugin directly from the shell, with no session started:

```shell
claude plugin install <plugin>@<marketplace>
```

The part after `@` names the marketplace, the catalog that Claude Code installs the plugin from. A developer who already has a session open uses the equivalent command at the Claude Code prompt:

```text
/plugin install <plugin>@<marketplace>
```

The two forms are tied to their places. The `claude plugin install` form is for the shell, while the slash form works only inside a running Claude Code session. Dmitri puts the shell form in his checklist.